Halfway through refactoring a data pipeline, a research scientist working with Claude Fable 5.2 in Claude Code grows tired of waiting for long edits to finish printing. He would like the same model to move quicker.

Fast mode does that, speeding up Claude Fable 5.2's output by as much as 2.5 times. In Claude Code, he turns it on by running this command while he is using Fable 5.2:

```
/fast
```

Two conditions apply to this route: Fable 5.2 must be the model in use, and Claude Code must be version 2.1.321 or later, so an older installation needs updating first. If he is on a subscription plan, Fast mode runs on usage credits, and a Team or Enterprise Owner has to turn it on first. Anthropic announced Fast mode for Claude Fable 5.2 on November 9, 2026.